**Code tab says "Error 403: Forbidden". Fix?**

*Claude Desktop, Code tab. Getting a 403. What do I try first?*

Sign out from the app menu and sign back in. For `Error 403: Forbidden` and other authentication failures in the Code tab, this is the most common fix.

If the error persists, confirm that your account has an active paid subscription: Pro, Max, Ultra, Team, or Enterprise. When the Claude Code CLI works but Desktop doesn't, quit the desktop app fully, reopen it, and sign in again. Finally, check your internet connection and your proxy settings.